**We're moving our agent to Claude Fable 5.2. Can I just swap the model name and keep our prompts as they are?**

Plan a review first. Prompts and harnesses (the code around the model that manages tools, history and reminders) often carry instructions tuned for an earlier model. In Anthropic's testing on Claude Fable 5.2, some of those older instructions and interventions made tasks more expensive, some produced side effects, and some had simply stopped doing anything.

The items worth checking are standing instructions to delegate, token budgets displayed in the prompt, harness code that edits earlier turns, "treat that answer as done" lines written for Claude Opus 5.5, instructions to think less, writing style rules, and accumulated notes or memories.